**Getting the requirements of a matched Medicare coverage policy**

To judge medical necessity, a prior authorization review needs the matched policy's coverage criteria, the diagnoses it covers, the documentation it requires and what it excludes. Once validation has turned up a Medicare LCD or NCD for the requested service, Claude is instructed to fetch those details by calling `cms_lcd_details(lcd_id="[LCD_ID]", include_codes=True)` through the CMS Coverage MCP Connector. The lookup is conditional on a policy having been found. It forms Step 4 of the Intake & Assessment subskill in Anthropic's Prior Authorization Review skill, in the anthropics/healthcare repository.